When a first draft comes back 80% right, the recommended move is to describe the needed changes and keep the draft instead of discarding it. Editing is quicker for Claude Cowork than regenerating from scratch, and the earlier conversation is still remembered. Anthropic makes this claim in the Claude Cowork Product Guide, which phrases the tip as "Iterate in place rather than starting over."